Preparation, follow-up, and reporting fill much of a sales week, and the information they need is scattered across a calendar, an inbox, and a CRM. A rep who wants that material gathered and drafted, with every point traced to the thread or record it came from, can connect those three tools to Claude. After the connections are in place, Claude can do the preparation and identify where each point originated.